A price-monitoring agent browses supplier websites on a very large monitor and hands each screen capture back to Claude. The captures fail with a validation error, although equally large product photos elsewhere in the product go through fine.

The two cases follow different rules on the Claude API. An ordinary oversized image is downscaled to fit the model's limits. A screenshot or zoom image returned in a `tool_result` to the computer use or browser use toolset is not: the API rejects it. The application has to resize those captures before returning them, to at most 2,576 px on the long edge and 4,784 visual tokens (28×28-pixel patches) on Claude 4.7 and later models, or 1,568 px and 1,568 tokens on all others.

If the developer wants the product photos to fail in the same loud way rather than shrink, setting the image block's `transformations` field does that.